A connect token that was copied from a Claude Enterprise MCP tunnel lets its holder take requests meant for your MCP servers, and a revoke doesn't end that instantly. Until the token's open connections close, the holder can keep taking your requests, and those requests can fail. The window closes within about 5 minutes, or within 1 hour if Anthropic's token check has an outage. The token on its own doesn't allow the holder to read what they take.